A nightly Python script writes descriptions for real estate listings with Claude. It crashes whenever it sends requests too quickly, and on other nights it saves descriptions that end halfway through. The developer wants one structure that deals with both problems.

With the Anthropic Python SDK, the two take separate paths. A failed Messages API request (HTTP 4xx or 5xx) is caught as `anthropic.APIStatusError`, whose `status_code` tells which failure occurred, such as 429 for rate limit exceeded or 500 for a server error. A cut-off description is a successful response, recognized by its `stop_reason`, the field that says why generation ended. Wrap the call in `try`, check `response.stop_reason` on success, and branch on `e.status_code` in the `except` block:

```python
client = anthropic.Anthropic()

try:
    response = client.messages.create(
        model="claude-opus-5-6",
        max_tokens=1024,
        messages=[{"role": "user", "content": "Describe a two-bedroom loft."}],
    )
    if response.stop_reason == "max_tokens":
        print("Response was truncated")
except anthropic.APIStatusError as e:
    match e.status_code:
        case 429:
            print("Rate limit exceeded")
        case 500:
            print("Server error")
```